Before building a Claude application for production, it is worth checking whether the project matches a common use case that Anthropic has already covered in depth. Five are covered: agents for commerce, summaries of legal documents, moderation of content, agents for customer support, and routing of support tickets. Each has its own in-depth production guide, and together they make up the Claude Platform use-case guides, titled "Guides to common use cases."